**Is `bold` still the way to emphasize `Text` in a Claude Code mod?**

Use `weight` for new work. Claude Code 2.1.299 (October 14, 2026) deprecated `bold` in favor of `weight` on `Text`, one of the elements a mod uses, along with `Box`, to render its interface. That release added four options to a mod's `Text` in total: `size`, `weight`, `mono` and `tabular`.

`Box` gained something in the same version: named spacing steps, which run from `xs` to `xl`. If your mod still sets `bold`, move it to `weight`, and confirm with `claude --version` that you are on 2.1.299 or later before you use the new options.